**Code review dispute: parsing Claude's tool arguments feels like overkill**

*A teammate rejected my pull request because I route Claude API tool calls in JavaScript by looking for a snippet of text in the serialized input. It passes every test today. Is she being picky?*

She's right. Tool-handling code should never do raw string matching on serialized tool input. Passing tests only show that the snippet fits the escaping of the model you use now, and Claude model versions differ in how they escape Unicode and forward slashes. Parse first and inspect the value:

```javascript
const raw = '{"route": "orders\\/open"}';

raw.includes('orders/open');              // false
JSON.parse(raw).route === 'orders/open';  // true
```

In Python, `json.loads()` does the same job.